The autonomy block that Anthropic wrote for Claude Fable 5.1 system prompts pushes the model to act without seeking permission, but it carves out one exception:

```text
Exception: when the user is describing a problem, asking a question, or thinking out loud rather than requesting a change, the deliverable is your assessment. Report your findings and stop. Don't apply a fix until they ask for one.
```

Under this clause, Claude Fable 5.1 is told to treat such messages as calls for findings, and a fix waits for the user's request.